**A single agent: when it is the right choice**

A single agent is the simplest of three ways to organize work with Claude Code and the Claude Agent SDK; the other two are subagents (a few specialized workers under a lead agent) and dynamic workflows (scripts that orchestrate many agents). It is the right choice when the task fits in one context window and doesn't need independent verification. Most tasks meet both conditions.